**`env : The term 'env' is not recognized`. I was following logout instructions for the `ant` CLI in PowerShell. What should I type, and how do I wipe all profiles?**

PowerShell has no `env` command, so clear the variable directly. Open a new window first, because the assignment clears `ANTHROPIC_BASE_URL` for that window:

```powershell
$env:ANTHROPIC_BASE_URL = $null; ant auth logout
```

The clearing step matters because, from `ant` 2.9.0, logout also revokes your Claude API tokens at the profile's saved `base_url` or else at `ANTHROPIC_BASE_URL`, so a proxy or gateway named in that variable could receive them. Plain `ant auth logout` deletes the active profile's tokens. Add `--all` to delete every profile. In shells that have `env`, the form is `env -u ANTHROPIC_BASE_URL ant auth logout`.